Several teams at Idris's company write Claude Code plugins, and he runs the build pipeline for all of them. He wants an automatic check that rejects badly formed plugin identifiers before anyone merges them.

The plugin-dev manifest reference gives a regular expression that validates the `name` field of `plugin.json`, the plugin's manifest file:

```javascript
/^[a-z][a-z0-9]*(-[a-z0-9]+)*$/
```

The pattern demands a lowercase letter first, allows lowercase letters and digits after it, and permits a hyphen only when more letters or digits follow. The reference's own examples give Idris test cases. `api-tester`, `code-review` and `git-workflow-automation` are valid. `API Tester` is invalid because of its capitals and space, `code_review` because of its underscore, `-git-workflow` because it begins with a hyphen, and `test-` because it ends with one.